Planning next month's staffing, an engineering manager needs to know who must be available if a plant system has to be reached through custom code or through its database. The `custom-connector` skill in Anthropic's Claude for Manufacturing plugin lists the handoffs on its access ladder. At Tier 3, a custom wrapper around a documented API, the skill produces the API assessment, the scoped surface design, the generated wrapper code, the field mapping and deployment instructions. An engineer then reviews, deploys and hosts it. At Tier 4, a read-only database view, the skill produces the view definition or SQL, the field mapping and an access request to hand to the database administrator (DBA). The customer's DBA creates the view and grants read access. He needs an engineer for the first route and the DBA for the second, since the skill hosts nothing itself.